**Which endpoint or block type delivers the outcome of a tool call that I already answered as running?**

Async tools on the Messages API use the ordinary `tool_result` block for this. The later block is called a late result: give it the `tool_use_id` of the earlier call and add it to your next `user` message. That message can also answer a call to the wait tool. Here, the first block answers `wait` and the second delivers the outcome:

```json
[
  { "type": "tool_result", "tool_use_id": "toolu_02", "content": "A result arrived." },
  { "type": "tool_result", "tool_use_id": "toolu_01", "content": "Job 12: 228 tests done. FAILED test_login" }
]
```

The second block has no `status` field, because a final result doesn't need one. Claude must have responded at least once since the call's previous result.